# Retrieving one plugin marketplace with the Claude Plugins API

The Plugins API is a part of the Claude API that includes endpoints for an organization's plugin marketplaces. Its Get Plugin Marketplace endpoint returns a single marketplace, selected by ID:

```
GET /v1/organizations/plugin_marketplaces/{marketplace_id}
```

The path parameter `marketplace_id` is a string that begins with the prefix `marketplace_`, as in `marketplace_01HxQ3v9KpZ2mTn8RwLc4Ys7`.

## Who can use it

Only Claude Enterprise organizations have the Plugins API. Claude Platform (Claude Console) organizations cannot use it, and neither can organizations that have HIPAA readiness enabled.

Within an eligible organization, the request must carry one of two kinds of key, each with a suitable scope (the permission attached to the key):

| Key type | Accepted scope |
|---|---|
| Admin API key | `read:plugins` or `read:org_audit` |
| Compliance Access Key | `read:compliance_org_data` |

The last row has a condition. Get Plugin Marketplace honors `read:compliance_org_data` only while the Compliance API is enabled.

## What comes back

A successful call returns a `BetaPluginMarketplace` object. Anthropic's example 200 response contains ten fields: `id`, `created_at`, `default_installation_preference`, `last_sync_ended_at`, `last_sync_read_sha`, `name`, `owner`, `source`, `sync_status` and `type`. In that example, `owner` is a nested object with a `type` key of its own, and the other nine fields hold strings. Three of the ten field names refer to syncing: `last_sync_ended_at`, `last_sync_read_sha` and `sync_status`.